# Where is it? Questions about finding controls in Claude Code Desktop

The answers below apply to the Code tab, which is Claude Code inside the Claude Desktop app.

**Where do I see what Claude changed?**
In the diff view, which lets you go through modifications file by file ahead of creating a pull request. Select **Changes**, or click the line counts (for example `+12 -1`) on the **Changes** card in the session details panel beside the chat. Unpushed changes can be missing from a cloud session's diff against the base branch.

**There is no Terminal, Changes, Browser, or Files button. How do I open those panes?**
Hover over the icons at the top of the session to read their names. If one is **Show side panel** or **Hide side panel**, show the panel and pick the pane from its list or **+** menu. Otherwise, open the **⋯** menu after the session title and look under **View options** or **More > View options**.

**How do I open Plan or Background tasks?**
Once the session has content for them, select them from the side panel, **View options**, or **More > View options**.

**Which app version do panes need?**
The pane layout, terminal, file editor, and view modes all require Claude Desktop v1.2581.0 or later. Mac users update through **Claude > Check for Updates…** and Windows users through **Help > Check for Updates…**. If the app came from the Microsoft Store, update it in the Store.

**Can a session be archived for me when its pull request is done?**
Yes. Turn on auto-archive in **Settings > Code** or **Settings > Claude Code**, and the session is archived when its pull request merges or closes.